**`external_user_details` update rules**

`external_user_details` is an optional body parameter of the Claude API's Update User Profile endpoint (`POST /v1/user_profiles/{user_profile_id}`). It holds details about the entity that the user profile represents, as the platform states them. Each field sent inside it replaces the stored value, and each field omitted stays unchanged. Once a value has been set it cannot be cleared, and `null` is rejected. The legacy `user-profiles-2026-03-24` and `user-profiles-2026-08-18` beta headers do not accept the parameter. This body changes only the account status:

```json
{
  "external_user_details": {
    "account_status": "suspended"
  }
}
```